`client.messages.stream()` in the Anthropic Python SDK opens a streaming Messages API request and is used in a `with` statement. The resulting `stream` object exposes `text_stream`, which yields the response text piece by piece. This basic request sends "Hello" to `claude-opus-5-6` with `max_tokens=256` and prints each piece as it arrives:

```python
client = anthropic.Anthropic()

with client.messages.stream(
    model="claude-opus-5-6",
    messages=[{"role": "user", "content": "Hello"}],
    max_tokens=256,
) as stream:
    for text in stream.text_stream:
        print(text, end="", flush=True)
```